**Q: So in the Cookbook's moderation pipeline, Claude looks at the ad and decides whether to block it, right?**

It doesn't make that decision. In the Claude Cookbook guide "Content policy enforcement with Claude", the per-item Claude call is an extractor (running on Sonnet) whose system prompt is:

```
You extract facts. You decide nothing about policy; report only what you observe.
```

Claude's job at that stage is to report fields such as `ad_category`, `disclaimer_text` or `age_gate_shown`. The policy decision comes afterward from a deterministic rule engine, written in Python, that checks those fields against JSON rules and never calls a model. If an ad is blocked, the cause is a named rule firing on the extracted values, and the explanation shows expected versus actual for each assertion.